**Removal of `disableDefaultPlugins` from Claude Desktop**

`disableDefaultPlugins` was a Claude Desktop managed configuration key that v1.18286.0 removed on 2026-07-02. It no longer had any effect, because the outcome was already fixed by the kind of deployment. Third-party deployments always skip the default plugin marketplaces, and standard deployments always include them, which left the key with nothing to decide.